With no read blocks configured, commands in the Claude Code sandbox get the default read access, under which common credential locations are already off limits. To block another file such as `~/.pgpass`, write its path as a string in an array and put that array in user, project, local or managed settings. The key that holds the array is `sandbox.filesystem.denyRead`, as in `{"sandbox": {"filesystem": {"denyRead": ["~/.pgpass"]}}}`.